**`domain_read_only` and `credential_host_restricted`: a shared escalation path**

`domain_read_only` and `credential_host_restricted` on a domain entry both point to an entry that the Claude Tag API can't modify. A domain entry allows or blocks hosts for a Bundle. The first code follows an attempt to update or delete a read-only entry. The second follows an attempt to allow a host that such an unchangeable entry blocks. In both cases, change the entry in claude.ai, and ask your Anthropic account team if it isn't listed there. Only Claude Enterprise organizations can use the Claude Tag API, which is in beta.